The resumption token is what continues a `pause_turn` response on a Claude Messages API request that enables Resumable Messages, a feature in beta that lets one turn span several requests. `pause_turn` is the stop reason returned when the server-side loop running server tools reaches its iteration limit. A continuation request that has Resumable Messages enabled must carry the token, because one sent without it can return a 400 error.